**The `anthropic-storage-` CloudFormation stack**

`anthropic-storage-<RoleDigest>` is the name of the CloudFormation stack for a customer-owned Amazon S3 bucket in Enterprise Frontier Safeguards (EFS, in beta). A setup with fixed role names uses `anthropic-storage-<organization ID>` instead. Either way, the name appears in your deploy command. Deleting this stack removes Anthropic's access to the bucket, which is the last step when you stop using it. The deletion keeps your bucket and its key.